**Q: We don't credit conversions to channels at all yet, and all these models are a bit overwhelming. Where should we begin?**

The performance-report skill in Anthropic's marketing plugin says to start with last-touch attribution, which credits the final interaction before a conversion, because it is the simplest and most actionable model. It then suggests comparing first-touch and last-touch results to see which channels drive awareness and which drive conversion. In the skill's view, multi-touch attribution is better than single-touch, and any model is better than none. It also warns that no model is perfect, so attribution should be used directionally and not as absolute truth.